The monitoring dashboard of a grocery delivery company fills with access-denied entries from CloudTrail whenever someone verifies the AWS KMS key used with Claude Platform. So far an engineer has been dismissing them by hand, and she wants a rule instead.

These entries come from Anthropic's checks on customer-managed encryption keys (CMEK), which add four expected access-denied errors each time on Claude Platform and Claude Enterprise. A filter that removes them has to match all three of these values:

* `requestParameters.encryptionContext.associatedData`: `Y21lay12YWxpZGF0aW9u`
* `userIdentity.accountId`: `915198916910`
* `resources.ARN`: `arn:aws:kms:<REGION>:<AWS_ACCOUNT_ID>:key/<KEY_ID>`

She fills in the region, AWS account ID and key ID of her company's key for the third value. The three conditions are joined with AND, so an entry that fails any of them stays on the dashboard.